Players of an interactive mystery game watch Claude's narration arrive word by word. Occasionally the text stops with a refusal, even though the developer listed two backup models and neither was tried. Other refusals in the same game move on to a backup model as expected.

The game uses client-side fallback, the beta SDK middleware on Claude Platform that retries refused requests on listed fallback models, and it has met a limit of streaming. To continue inside a stream, the middleware needs a credit token, and some refusals come with none. When the token is missing, the stream ends in the refusal with fallback models still unused.

The developer has two remedies. He can send that request again without streaming, or he can handle the refusal in the game's own code, for example by showing the player a different scene prompt. Which cases lack a token is documented for each SDK.